When an output relies on a default setting that ought to be tuned, a skill in the litigation-legal plugin from Anthropic's claude-for-legal repository says so. That notice points counsel to something worth adjusting, and it is how the plugin's house configuration gets better with use instead of staying fixed after setup. The configuration in question is called the practice profile, and the Litigation Counsel Plugin stores it at this path:

```
~/.claude/plugins/config/claude-for-legal/litigation-legal/CLAUDE.md
```